Parallel tool use lets Claude call multiple tools in a single response. On Claude Platform, twenty models support it:

- Fable: `claude-fable-5-2`, `claude-fable-5-1`, `claude-fable-5`
- Mythos: `claude-mythos-5-2`, `claude-mythos-5-1`, `claude-mythos-5`, `claude-mythos-preview`
- Opus: `claude-opus-5-6`, `claude-opus-5-5`, `claude-opus-5`, `claude-opus-4-8`, `claude-opus-4-7`, `claude-opus-4-6`, `claude-opus-4-5-20251101`
- Sonnet: `claude-sonnet-5-6`, `claude-sonnet-5-5`, `claude-sonnet-5`, `claude-sonnet-4-6`
- Haiku: `claude-haiku-5-5`, `claude-haiku-4-5-20251001`